**`isolatePeerMachines`**

`isolatePeerMachines` is a Claude Code setting for cross-session messaging, the feature through which Claude in one of your sessions sends text to another of your sessions. Setting it makes your approval a requirement before one of Claude's messages goes beyond the machine the session runs on. It concerns outgoing messages that leave the machine. What a session does with the messages it receives is governed by a different setting, `crossSessionInbound`.